**One place for routines, saved memory and outbound requests in Claude Tag**

An Owner of a Claude organization who wants to check the routines set up in channels, read what Claude has saved, or download records of outbound requests can do all three on a single admin page. Those jobs map to tabs named Scheduled work, Memory and Network events. To get there, choose Claude Tag in the admin settings sidebar and pick Activity beneath it, or go straight to `claude.ai/admin-settings/claude-tag/audit`. This is Claude Tag's Activity page.